**Q: I remember batch discounts only applying to the prompt side. For Claude Haiku 4.5, do I still pay full price for generated tokens in a batch?**

No, the discount covers both sides. The Batch API takes 50% off input and 50% off output. Claude Haiku 4.5's base prices are $1 per million input tokens and $5 per million output tokens, so batch requests come to $0.50 and $2.50 respectively.

As a worked example, a job with 10 million input tokens and 2 million output tokens costs $10 + $10 = $20 at base prices. Sent through the Batch API, the same job costs $5 + $5 = $10. These figures leave out prompt caching, which has its own rates on the Pricing page: https://platform.claude.com/docs/en/about-claude/pricing